**Worked example: one supplier's farm in the EUDR compliance plugin**

Suppose a user is reviewing a single supplier's farm with EUDR compliance, a plugin found in the Claude marketplace (claude.com/marketplace/plugins/eudr-compliance). Its listing says that it checks farm plots for forest loss after the cut-off of the EU Deforestation Regulation (EUDR), identifies missing Article 9 information for each supplier, and prepares a signed Annex II Due Diligence Statement. The order of steps below is only an illustration, but each effect is one that the listing warns about.

*Correcting the boundary.* The user sets a new boundary for the farm. The boundary that was there before is replaced by the new one.

*Working with the plots.* The user runs the plot and farm tools. These tools send plot geometry, the shape of a plot, to emem.dev, which is where the measurement takes place.

*Looking for gaps.* The user has the plugin find which Article 9 information is missing for this supplier, and then makes a supplier request. That request generates a link, and its holder can use it to submit data.

*Preparing the statement.* Last, the user asks for the signed Annex II Due Diligence Statement. Credits are spent, and a 7-day share link is published.

By the end, one boundary has been overwritten, plot geometry has gone to emem.dev, credits have been used, and two links have been created.